The Zoom Video SDK for web uses WebAssembly and must run client-side only, a point marked "CRITICAL" in the framework reference of the Zoom plugin, a partner-built Claude plugin in Anthropic's knowledge-work-plugins repository. In Next.js, importing `@zoom/videosdk` at the top level causes server-side rendering (SSR) issues. The reference gives two remedies: the `'use client'` directive or a dynamic import with SSR switched off.

```tsx
'use client';

// Or use dynamic import
const ZoomVideo = dynamic(() => import('@zoom/videosdk'), { ssr: false });
```